**Our people use the Google sign-in button inside Claude Desktop (Claude Models on Google Cloud, Anthropic managed). One user keeps seeing HTTP 401 and an expired session. What should I try?**

Have the user sign in again first. With in-app Google sign-in in Claude Desktop on 3P, that is the first check for an HTTP 401 or an expired session on Claude Models on Google Cloud (Anthropic managed). If the error persists after a fresh sign-in, go to your Google administrator and ask whether a Context-Aware Access rule is blocking the OAuth client that the sign-in uses. These steps are for in-app Google sign-in. Setups based on gcloud sign-in, a credentials file, or a helper script have different checks for HTTP 401.